A developer at a tutoring company has embedded video calls in the student portal. The designer sends back a list: hide the invite link, drop a few toolbar buttons, and ideally restyle everything. The developer wants to know which of these requests are realistic.

The Zoom plugin covers this ground. It is a partner-built Claude plugin for planning, building and debugging Zoom integrations, kept in the GitHub repository anthropics/knowledge-work-plugins. Its meeting-sdk web reference, titled "Web Component View: UI Customization and Limitations", addresses common questions such as "How do I hide meeting info / passcode / invite URL?", "How do I remove Participants / Audio / Video / Share buttons?" and "Can I fully customize the Meeting SDK UI?"

The file is `partner-built/zoom-plugin/skills/meeting-sdk/web/references/component-view-ui-customization.md`, and its three sample questions match the designer's list.